**`.claude/settings.json`, Claude Code's shared project settings**

`.claude/settings.json`, located inside a project folder, is Claude Code's shared project settings file. It affects everyone who works in the folder containing it. Teams use it for permissions, hooks, plugins and the environment variables the project needs. Sharing depends on version control: the file reaches teammates' clones and Claude Code cloud sessions only once you commit it. Before that, it is an ordinary file on your disk that nobody else has.